# Decision guide: SSH or HTTPS for Claude Code marketplace clones

Claude Code clones a git-hosted plugin marketplace, the catalog it installs plugins from, without letting git prompt you. The protocol to rely on is the one that already authenticates silently on your machine.

## What happens by default

For a marketplace given as a GitHub `owner/repo`, Claude Code clones over SSH when an SSH key for GitHub looks configured. If that clone fails, it falls back to HTTPS.

## Requirements for each protocol

| Protocol | What must be true | Check |
|---|---|---|
| SSH | No passphrase prompt, and the host is already in `known_hosts` | `ssh -T git@<host>` |
| HTTPS, GitHub | The credential helper holds a token, set up with `gh auth login` and `gh auth setup-git` | Unset `GIT_ASKPASS`, then `git -c core.askPass= ls-remote <url>` |
| HTTPS, another host | A personal access token is stored in your git credential helper | Same as the row above |

**Stay with the default** when the SSH check passes cleanly.

**Skip the SSH attempt** when HTTPS is the protocol that works for you, by setting an environment variable:

```shell
export CLAUDE_CODE_PLUGIN_PREFER_HTTPS=1
```

After a failed add or update, rerun it once your protocol's check succeeds without a prompt.

## When a plugin clone reports `The retry over SSH failed too`

Verify the repository and your credentials, then make two more checks. Confirm that this machine can reach `github.com`. Confirm also that the repository and `ref` named in the plugin's marketplace entry exist. If either is missing, the marketplace's owner has to fix the entry, and you refresh the catalog before retrying. Then run `claude plugin install` in your shell again.